**Tracking which skill version members get**

The version of a skill that members receive is called its served version. It is updated when the owner or an administrator picks a version, when a saved version becomes the served one, or when an accepted library submission is published into the skill. The Claude API's feed at `GET /v1/compliance/activities` logs these updates as `claude_skill_served_version_updated`, or as `claude_plugin_served_version_updated` if the skill works as a plugin. Watching that type alone can miss changes, because a version served immediately on saving may show up solely as `claude_skill_version_created`.